Which import does a Go file need for each OpenTelemetry task when tracing Claude API calls with the Anthropic SDK? Registering a tracer provider (`otel.SetTracerProvider`), registering a propagator (`otel.SetTextMapPropagator`) and getting a tracer to start spans (`otel.Tracer`) all depend on `go.opentelemetry.io/otel`. The propagator value itself (`propagation.TraceContext`) and the carrier that wraps request headers (`propagation.HeaderCarrier`) live one path segment deeper, in `go.opentelemetry.io/otel/propagation`.

```go
otel.SetTracerProvider(provider)
otel.SetTextMapPropagator(propagation.TraceContext{})
propagation.TraceContext{}.Inject(ctx, propagation.HeaderCarrier(req.Header))
```